**After disabling the workspace key, is the whole bucket covered?**

*Q: Experienced with KMS, newer to Claude Platform. We use customer-owned storage plus a customer-managed key. I assumed disabling that key would affect every object in the bucket.*

It affects only the content that the key encrypts, and that varies by data type. Transcripts and Safety Cases in your bucket are encrypted by the bucket's key and nothing else, so the customer-managed key (the one from your key management service that's attached to the workspace) has no part in protecting them. Sealed Safety Data is different: both keys apply. Anthropic encrypts its content under the customer-managed key before writing it, and your storage service then encrypts the stored object under the bucket's key. Those two keys must be different keys.